A build engineer's generator writes a Claude Code plugin into a scratch folder and wipes that folder a few minutes later. He worries that the plugin will vanish with it, and he has started bumping a version number by hand on every run.

A `command` plugin source in `copy` mode covers both worries. A `command` source is a marketplace entry whose shell command prints the plugin directory's path, and `copy` is its default `mode`. Claude Code copies the printed directory into the plugin cache, so the generator can delete or rewrite the folder once the command exits. The plugin version is derived from a hash of the copied files, and a re-run that yields identical files counts as up to date.

Copy mode has a size ceiling: the install or update fails if the directory exceeds 256 MiB or holds more than 20,000 entries.